Some time ago, a back-office automation firm arranged for Anthropic not to keep its Claude API prompts and responses. A new customer, a hospital, now wants patient intake forms processed, and the firm's admin expects to accept the health-data agreement with a few clicks.

That shortcut is closed to this organization. The earlier deal is a zero data retention (ZDR) arrangement, and the self-serve HIPAA configuration in the Claude Console isn't available to an organization that has one. HIPAA readiness is the Claude API arrangement for protected health information (PHI), used with a signed Business Associate Agreement (BAA).

The admin should read Anthropic's HIPAA Implementation Guide at `https://trust.anthropic.com/resources`, which explains how the BAA applies to an organization with ZDR. ZDR is not a prerequisite: an organization handling PHI uses HIPAA readiness and does not also need ZDR.